**Can I just paste the API key into the system prompt?**

*Quick prototype on Claude Managed Agents. Telling the agent the key in its system prompt or my first message seems way simpler than setting up credentials.*

Don't do it. API keys placed in the system prompt or in user messages persist in the session's event history, so the secret remains recorded after the call that needed it. Two supported routes exist. Store the key in a vault, the Managed Agents credential store, where it stays out of the sandbox and Anthropic-side proxies inject it into outbound requests. Where vault credentials don't fit, register a custom tool so that your orchestrator holds the key, runs the call and returns `user.custom_tool_result`.